**How a Zoom Cobrowse customer page obtains its JWT**

Before a customer can authenticate to the Zoom Cobrowse SDK, the page needs a JSON Web Token (JWT) from the developer's token service. The Zoom plugin for Claude, partner-built and kept in anthropics/knowledge-work-plugins, shows this in its get-started guide as a JSON POST whose reply contains a `token` field. The example builds the user ID by appending `Date.now()` to `'customer_'` and sends a user name. The field that marks the requester as a customer is `role: 1`.

```javascript
headers: { 'Content-Type': 'application/json' },
body: JSON.stringify({
  role: 1,
  userId: 'customer_' + Date.now(),
  userName: 'Customer'
})
```